**Checking my memory: the Zoom Contact Center video client has more than one event with "end" in the name, doesn't it?**

It does, three of them. The Contact Center Web Reference Map in the Zoom plugin, part of Anthropic's knowledge-work-plugins repository, lists `video-end`, `video-click-end` and `video-force-end` as separate video client events. The full list in the map has six entries: `video-start`, `video-end`, `notification-join-call`, `video-click-end`, `video-force-end` and `task-created`. All six names are lowercase and hyphenated, and two of them, `notification-join-call` and `task-created`, lack the `video-` prefix. The map records only the names, without saying when each fires. Among its primary docs it links Zoom's web video page at https://developers.zoom.us/docs/contact-center/web/video/.